**A warning at launch after adding dozens of helpers**

Over a year, Fatima's engineering team has collected many custom helpers, and several authors pasted whole paragraphs of guidance into the blurb that says what each one does. Now a warning appears at launch, and she worries that some helpers have been dropped.

None have been dropped. In Claude Code these helpers are subagents, and the blurb is the `description` field, which Claude reads to decide when to delegate a task. Descriptions take up context, so Claude Code shows a startup warning once the combined descriptions of subagents other than the built-in ones pass 15,000 tokens. It still loads every subagent.

The remedy is to keep descriptions brief. Fatima trims each `description` field and moves the detail into that subagent's system prompt, which loads only when the subagent runs.